**No Claude app to install in GitLab**

An admin who has already set up GitHub for Claude Tag may look in GitLab for a Claude app to install and will not find one, because none exists for GitLab. What takes its place is an identity: Claude gets a GitLab user created for it. The personal access token belonging to that user is what the admin saves as the GitLab connector in Claude Tag.